Kwame, a DevOps engineer, is trimming a session in the Claude Desktop Code tab down to the folders it needs. Two of them refuse to go: `infra/staging`, which he added along with `infra`, and the project folder itself.

The usual route, on Claude Desktop v18.57950.1 or later, is **Remove folder** in the **Environment** card of the session details panel. When a folder can't be removed, the fix depends on the case.

If removal fails because the folder is inside another added folder, remove the outer folder, then the inner one. Kwame removes `infra` first and `infra/staging` second.

In any other case, such as the project folder or a cloud session's repository, a new session is needed. If the session's saved environment lists the folder under **Folders**, he removes it there. Then he starts a new session without the folder or any folder that contains it.